**`low` vs `medium` on Claude Opus 5.5: token numbers?**

Anthropic sent one prompt at each effort level, three runs on Claude Opus 5.5. Effort sets how many tokens Claude spends on a response. The ranges for the bottom two levels were:

| Level | Output tokens | Thinking tokens |
| --- | --- | --- |
| `low` | 468–495 | 14–16 |
| `medium` | 540–569 | 77–97 |

Thinking stayed under 100 tokens at both levels in those runs. The prompt asked for a recommendation in under 200 words on splitting a monolith into microservices. A different prompt or model gives different counts, so measure your own requests before planning around these figures.